**We shipped our scheduled deployment without any cost limit. Must I recreate it, and how would I confirm the limit stuck? Using the Python SDK.**

Recreating isn't needed. Update the existing Claude Managed Agents deployment (beta) with a `budget`, then read the value back from the returned object:

```python
updated_deployment = client.beta.deployments.update(
    deployment.id,
    budget={
        "type": "limit",
        "max_list_cost": {"amount": "2000", "currency": "USD"},
    },
)
print(updated_deployment.budget.max_list_cost.amount)  # 2000
```

The printed `2000` is in cents and stands for $20. Treat it as a per-run cap: the deployment, which starts agent sessions on its cron schedule, gives every new session its own $20 limit instead of sharing one limit across runs. The update applies to runs started afterward.